**A personal MCP server stops loading**

Tomás, a data engineer, added a database MCP server to his own Claude Code setup months ago. After an IT rollout, its tools are missing from Code, the embedded Claude Code interface in Claude Desktop on third-party (3P).

The likely cause is a combination of settings. His administrator set `parentSettingsBehavior` to `"merge"` in the Claude Code managed settings, which layers Claude Desktop's policy values under the Claude Code policy. If `managedMcpServers` lists a server, or if `allowedPluginMcpServers` is set, `"merge"` has a second effect: Code sessions no longer load the MCP servers that users add to Claude Code.

Either key is enough to cause this under `"merge"`. An administrator planning the same rollout should look at both keys and check which MCP servers load in Code sessions before deploying `"merge"`.